**Annotated listing: a `diagnosticsFor` helper for Claude API conversations in Go**

Cache diagnostics is a Claude API request setting, `Diagnostics`, that accompanies prompt caching. It has to be sent on every turn of a conversation, and its value differs between the first turn and the rest. A small Go helper keeps both cases in one place.

```go
import (
    "github.com/anthropics/anthropic-sdk-go/v2"
    "github.com/anthropics/anthropic-sdk-go/v2/packages/param"
)

func diagnosticsFor(previousID string) anthropic.DiagnosticsParam {
    if previousID == "" {
        return anthropic.DiagnosticsParam{PreviousMessageID: param.Null[string]()} // (1)
    }
    return anthropic.DiagnosticsParam{PreviousMessageID: anthropic.String(previousID)} // (2)
}
```

**(1) The opening turn.** No earlier message exists yet, and the tempting return value is `anthropic.DiagnosticsParam{}`. That empty struct sends nothing. The explicit null from `param.Null[string]()` is what the first turn requires, which is why the listing imports the SDK's `packages/param` package.

**(2) Every later turn.** `PreviousMessageID` carries the ID of the previous response, wrapped in `anthropic.String`. The caller saves `previous.ID` after each response and hands it to the helper next time.

The cache marker is a separate setting on the request. A developer either sets `CacheControl` on a chosen block, such as the last `System` block, or sets the top-level `CacheControl` on `MessageNewParams` and has it auto-placed on the last cacheable block.

Hits are confirmed from the response. After each call, the loop can print `resp.Usage.CacheCreationInputTokens` and `resp.Usage.CacheReadInputTokens` next to the turn number.